An IT administrator at a university is filling in the registration for an app that transcribes staff meetings. He faces a list of notifications to subscribe to and wonders which ones tell the app that a live stream has begun or ended. The app is a Zoom General App using Realtime Media Streams (RTMS). The `zoom-rtms` skill in the partner-built Zoom plugin says to search "rtms" under Add Events and select:

- `meeting.rtms_started`
- `meeting.rtms_stopped`
- `webinar.rtms_started` (if using webinars)
- `webinar.rtms_stopped` (if using webinars)

Because this app covers meetings only, he selects the two `meeting` events and leaves the rest. Should the university later use the app for webinars, he would add `webinar.rtms_started` and `webinar.rtms_stopped`. The started event matters because the RTMS backend waits for it before stream processing begins.